Prompt caching can be a strong cost saver on the Claude API without being a speed improvement. On a short prompt, the time a cache read saves may be too small to measure, even while the bill drops a great deal. The test is the measured wait: if the seconds do not change with caching on, caching is not a latency lever for that workload. Keeping or removing it then becomes a question of cost alone. On a long prompt, by contrast, the time saved can be large.